When switching models doesn't help and each choice fails, the place to check is the account or project handling the organization's requests. This applies to direct connections to Amazon Bedrock or Google Cloud Vertex AI and to LLM gateways with a `gateway_api_format` of `bedrock` or `vertex`. One of the offered models, at minimum, must be enabled there, and a gateway must route its ID. Once both points are confirmed, the user selects that model in the Claude for Outlook model menu.